**Clearing a mark and handling a cease and desist**

For a first pass at trademark clearance, with a knockout check and confusion heuristics, Claude for Legal provides `/ip-legal:clearance`, the command of the Trademark Clearance Screener. Drafting or triaging a cease and desist (C&D) in line with the user's enforcement posture is done with `/ip-legal:cease-desist`, which runs the Cease & Desist Drafter. Anthropic ships the pair in the `ip-legal` plugin, and an attorney reviews whatever they draft.